**Uploading Skill files one by one with cURL. How does the Claude API know which file is which?**

It goes by the file name that you attach to each file. When you upload a custom Agent Skill (a bundle with a `SKILL.md` file plus scripts or resources) through the Skills API, cURL supplies that name with the `;filename=` suffix. In the SDKs, the file name arguments do the same job.

Choose those names with the layout rule in mind. `SKILL.md` has to be at the upload root or at the top of a single enclosing folder, so an attached name such as `financial_skill/SKILL.md` fits. If you would rather upload a directory, use the Python SDK's `files_from_dir()`, the Rust SDK's `Upload::from_dir()` or the CLI's `ant apply`.